When questions about Claude Code in a team channel start getting answered by colleagues rather than by the one engineer who promoted the tool, that engineer's role has succeeded. The way to reach this point is a small set of low-effort habits that carry momentum without anyone steering, and it requires no formal program or ownership of a rollout. Anthropic's Claude Code champion kit calls the promoting engineer a champion and names this part of the role "Grow the circle."